UKG Bryte, the plugin that brings an organization's UKG HR and workforce data into Claude, is in Beta Early Access. According to its listing in the Claude marketplace, UKG customer administrators can apply for access. The plugin covers finding people and org charts, checking time-off balances, and requesting and tracking time off.